`case "succeeded":` is the branch that extracts text when Anthropic Python SDK code matches on `result.result.type` for results of the Claude API's asynchronous Message Batches API. It reads the message from `result.result.message`, then picks the first text block, or `""` if there is none. The syntax requires Python 3.10+; earlier versions use `if/elif` chains.

```python
for result in client.messages.batches.results(message_batch.id):
    match result.result.type:
        case "succeeded":
            msg = result.result.message
            text = next((b.text for b in msg.content if b.type == "text"), "")
            print(f"[{result.custom_id}] {text[:100]}")
```